**Cowork Memory: What the Plugin Is**

Cowork Memory is a plugin listed in the Claude marketplace. Its purpose is persistent memory across Cowork sessions, meaning that context from one session is still available in a later one. According to the plugin's listing, it automatically recalls four kinds of material: past decisions, file changes, insights and errors. The listing gives the aim as "so you never lose context between sessions."

The listing also states where the idea came from. It describes Cowork Memory as "Inspired by claude-mem, rebuilt natively for Cowork." On that account, claude-mem is the inspiration and Cowork is the environment for which the plugin was rebuilt.

Two kinds of component make up the plugin. The first kind is the skill, a named capability that comes with a description of when to use it. There are seven skills: cowork-mem, do, knowledge-agent, make-plan, mem-search, smart-explore and timeline-report. The second kind is the hook, and the plugin has one, PostToolUse, which runs after a tool call.

Among the seven skills, cowork-mem is the one whose description repeats the plugin's headline purpose, persistent memory across Cowork sessions. It has two intended moments of use. At the start of every session, it is meant to recall what happened before. Throughout any session, it is meant to save important context, including decisions and file changes. The other six skills are described differently, because each is tied to particular things that a user might say or ask, such as a request for a plan or a question about an earlier choice.